**From raw content blocks and `usage` to a viewable report**

Suppose a custom eval harness stores raw content blocks and `usage` data for each Claude call, in a layout that the claude-api skill's full hill-climb viewer does not read natively. The content blocks need to become a list of conversation turns, `Turn[]`. The `usage` data is the basis for calculating `RepResult.perf`. The metrics being tracked must also be declared. Code that performs these three steps for `build-report.mjs` is an adapter, and it goes to `render()`.